The Defense.com Threat Analysis plugin for Claude, which links Claude to a user's Defense.com portal, offers four ways to filter threats and security issues. A user can narrow results by risk level, by source type, by assignee, or by keyword. Several of the plugin's tool names match these filters, including `get_threats_by_source`, `get_threats_by_assignee` and `search_threats_by_keyword`.